A compaction block, typed `anthropic.BetaCompactionBlock` in the Anthropic Go SDK, carries a summary returned by the Claude API's beta compaction feature (`compact-2026-01-12`). That summary can hold secrets, so an application should neither show it nor write it to logs. The loop below discards the block's value and prints only a fixed label:

```go
// Don't show or log the summary: it can hold secrets
for _, block := range resp.Content {
    if _, ok := block.AsAny().(anthropic.BetaCompactionBlock); ok {
        fmt.Println("compaction block")
    }
}
```